**Checking that a Claude Code mod's command uses its configured value**

Suppose a Claude Code mod answers `/hello` with whatever `greeting` its manifest's `userConfig` holds, and you want proof that a changed value reaches the reply. Running the command through `$.command.run` is the test's first call on `$`, which is the moment the mod loads and `register` receives its configuration: the overridden `greeting` plus the remaining manifest defaults. The override comes from the `options` field of `test()`, and `timeoutMs` here raises the limit to 10 seconds.

```typescript
test('greets with the configured word', { options: { greeting: 'yo' }, timeoutMs: 10000 }, async ($, on) => {
  const answer = await $.command.run({ command: 'hello', args: '' })
  expect(answer.text).toBe('yo')
})
```